# The setting someone else controls

Kwame, a data analyst at a furniture maker, has updated the model name in his own scripts. Some of the tools he uses, however, run on a model that the company's administrator chose. He asks what happens if one of those is missed.

If the missed setting points to Claude Opus 4.5, it stops working at retirement. Anthropic's deprecation notice of November 23, 2026 states that once Opus 4.5 retires on a platform, requests to it there fail. On the Claude API, retirement comes on January 22, 2027.

Anthropic's advice has two parts. Users should change Claude Opus 4.5 anywhere they have set it themselves, and they should ask their administrator to change any model the administrator set. Kwame has handled the first part in his scripts, so his remaining job is to ask the administrator to replace Opus 4.5 in the other settings.